**Is there a way for Claude to run a prompt later, on a timer, in the TypeScript Agent SDK? Sometimes I want it repeated and sometimes only once. Also, is the time UTC?**

The `CronCreate` tool handles this. It schedules a `prompt` using a 5-field `cron` expression, interpreted in local time rather than UTC. For a one-time run, `recurring` is set to `false`, and the job fires once at the next time the expression matches.

```typescript
type CronCreateInput = {
  cron: string;
  prompt: string;
  recurring?: boolean;
  durable?: boolean;
};
```

By default a job is session-scoped, meaning it belongs to the session that created it. The `durable` flag requests persistence across restarts, though not every session supports that; the `durable` field in the tool's output reports whether the job persisted.